**`/plugin install` with `--marketplace` in Claude Code**

The `--marketplace` option of `/plugin install` arrived in Claude Code 2.1.275. The command takes a plugin and a marketplace source in this form:

```
/plugin install <plugin> --marketplace <source>
```

When it runs, Claude Code offers to add the named marketplace before it installs the plugin. Here `<plugin>` stands for the plugin to install, and `<source>` stands for the source of the marketplace.